An IT administrator, Fiona, gets a ticket: a developer's plugin tests in Claude Code are refused whenever a shell is granted, and the pasted progress line stops mid-sentence. She needs to know whether one of the company's settings is responsible, and which.

When a managed settings key makes `claude plugin eval` refuse a Bash or PowerShell grant, the error ends with `this machine's managed settings:` and then the key. The per-run progress line cuts off that ending, so the developer has to look elsewhere:

- Without `--json`, the summary table's `NOTES` column shows it, as in `sandbox.enabled is false`.
- With `--json`, the JSON result holds it in the run's `error` field.

With the key in hand, Fiona can decide whether the setting may change for that machine. Otherwise the developer drops the shell grant from the run.